Two candidate IDs sit in front of a systems administrator at a brewery. His company has its own Anthropic organization for internal experiments, and it also buys a distributor-ordering assistant from a vendor on Claude Platform. The vendor asked him to create an encryption key, and the cloud guide wants "your Anthropic organization ID".

For a customer-held key under Enterprise Frontier Safeguards (EFS), the right value is the vendor's organization ID, printed in the key setup instructions that the vendor sent. It goes wherever the AWS KMS, Google Cloud KMS or Azure Key Vault guide asks for an Anthropic organization ID, even though the brewery has one of its own. Together with the user profile ID, it ties the key to the brewery's account with the vendor.

Help follows the same route: where the guide says to contact Anthropic, the administrator contacts the vendor.